**One question to send back to procurement**

"Claude is approved through Google Cloud," says the email that reaches a developer building a library's book-recommendation kiosk in TypeScript. He opens a terminal and realizes that the email does not tell him what to install.

He needs to ask who manages the offering, because Claude Models on Google Cloud comes in two forms with different Anthropic TypeScript SDK clients.

If the answer is Google managed, the client is `AnthropicVertex`:

```bash
npm install @anthropic-ai/vertex-sdk
```

If the answer is Anthropic managed, the client is `AnthropicGoogleCloud`, which is in beta:

```bash
npm install @anthropic-ai/google-cloud-sdk
```

In the Anthropic-managed case he should also ask for the workspace ID. He passes it to the `AnthropicGoogleCloud` constructor as `workspaceId`, or he sets the `ANTHROPIC_GOOGLE_CLOUD_WORKSPACE_ID` environment variable on the kiosk's server.